**Allowed API paths** is the setting that lets a Claude Tag authorization server connection allow hosts covering the token endpoint's own host. The connect dialog in **Federated agent access** accepts such hosts, for example `*.example.com` when the endpoint is on `auth.example.com`, only if you also list **Allowed API paths**. The rule is checked again on every request. Because the dialog already enforces it, the HTTP 403 about allowed hosts including the token endpoint isn't expected.